A backend developer at an events agency has a webinar video arriving as a stream and wants it stored in her company's Amazon bucket.

The Zoom plugin for Claude covers this in its Recording & Transcription guide. The upload to Amazon S3 uses `S3Client` from `@aws-sdk/client-s3` and the `Upload` class from `@aws-sdk/lib-storage`:

```javascript
async function uploadToS3(stream, key) {
  const s3 = new S3Client({ region: 'us-east-1' });

  const upload = new Upload({
    client: s3,
    params: {
      Bucket: 'zoom-recordings',
      Key: key,
      Body: stream,
      ContentType: 'video/mp4'
    }
  });

  await upload.done();
  return `s3://zoom-recordings/${key}`;
}
```

Four params are passed: `Bucket` names the destination, `Key` is the object's name, `Body` is the stream, and `ContentType` is `'video/mp4'`. The function awaits `upload.done()` before it returns the object's S3 address.